A slide can pass a visual check and still look wrong in Microsoft PowerPoint when the check was done in LibreOffice. Font substitution, subtle shifts in alignment and gradient problems go undetected, while structural faults such as missing content, broken tables and leftover placeholder formatting are caught. The reason given is that LibreOffice renders PowerPoint files inaccurately, distorting fonts, gradients, shape positions, text wrapping and some table formatting. This warning comes from the pitch-deck skill in Anthropic's anthropics/financial-services repository, which relies on LibreOffice for validation and labels the gap a critical rendering limitation.